**Q: How do I list only the cloud sessions created after a certain date with the Claude Compliance API? A curl example would help.**

Use the `created_at` range parameters on the remote session list, available to Claude Enterprise organizations. There are four bounds, `gte`, `gt`, `lt` and `lte`, and each takes an RFC 3339 timestamp. This cURL request lists remote sessions, such as cloud Cowork and Claude Tag sessions, created on or after June 1, 2026:

```bash
curl --fail-with-body -sS -G \
  "https://api.anthropic.com/v1/compliance/apps/sessions/remote" \
  -H "x-api-key: $ANTHROPIC_COMPLIANCE_ACCESS_KEY" \
  -H "anthropic-version: 2026-10-21" \
  --data-urlencode "created_at.gte=2026-06-01T00:00:00Z" \
  --data-urlencode "limit=100"
```

The key in `x-api-key` is a Compliance Access Key with the `read:compliance_user_data` scope.